A developer at a regional shipping company builds a question-answering tool over internal reports, with Claude on Google Cloud's Vertex AI writing the answers. Broad questions work well, but when dispatchers type an exact container code, the tool pulls up passages about similar shipments that never mention that code.

The weak spot is the retrieval step of the retrieval-augmented generation (RAG) pipeline, the part that finds document chunks before an answer is written. It uses only semantic search, which focuses on meaning rather than exact matches, so it can miss the precise term a query needs. Anthropic's Claude with Google Cloud's Vertex AI course points out that semantic search alone doesn't always return the best results. The fix is to add lexical search, which matches exact terms, using the BM25 algorithm, and to combine its results with the semantic ones.